Suppose a person marks a security control as Completed in claude.ai, writes an answer to the page's question, and later has their account deleted. The control, the value and the date remain stored, and so does the written answer, but the stored fields no longer hold that person's account. Anthropic handles account deletion this way for Security posture attestations: fields kept minus the account, comment kept.